Meetings and events on an Outlook calendar go unchecked when an organization blocks Microsoft Purview labels for Claude. In Claude for Outlook, an email or draft with a blocked label shows "Claude is unavailable for this email", but no label check runs on a calendar item. Calendar items are among the cases left uncovered by sensitivity label blocking, an Enterprise plan feature for people signed in with their Claude organization account.